C2SP tlog-tiles is an open specification for serving a tamper-evident log as signed checkpoints plus tiles of hashes and entries. The Access Transparency transparency log (beta) follows its wire format exactly for checkpoints, tiles and entry bundles. Because tiles contain what is needed to compute any proof, the Compliance API's `/inclusion` and `/consistency` endpoints are only conveniences. Their output does not have to be trusted: check the hashes they return against a signed checkpoint.